**Picking a Haiku for a multi-step tool agent. Does the version matter if I want it to rethink after each result?**

It matters a lot. The feature is interleaved thinking, which is reasoning between tool calls. Claude Haiku 5.5 has it as an available feature, part of adaptive thinking and on by default in the Messages API. Claude Haiku 4.5 has it only in beta, and only with extended thinking, which is deprecated, plus the `interleaved-thinking-2025-05-14` header. The split is the same for the Messages API on the Claude API, Amazon Bedrock, Amazon Bedrock (bedrock-runtime), Claude Platform on AWS and Claude Models on Google Cloud (Anthropic managed). Choosing Claude Haiku 5.5 avoids both the beta and the deprecated mode.